**Two levels of addresses for skills**

Priya is drawing a diagram of a client library for her logistics company before writing any code. She wants to know whether reusable skills and their individual revisions live at the same address, or whether her library needs two groups of methods.

It needs two. The Skills API reference on the Claude platform (platform.claude.com) puts the endpoints that act on skills themselves under `/v1/skills`. Endpoints that act on versions of a skill sit one level deeper, under `/v1/skills/{skill_id}/versions`.

```
/v1/skills
/v1/skills/{skill_id}/versions
```

The version-level path contains the `{skill_id}` placeholder, so every version call in the Skills API names the skill it belongs to. Priya can therefore plan one group of methods built on `/v1/skills` and a second group that always takes a skill's ID and appends `/versions`. Each level offers create, list, get and delete operations.